**Q: How does Anthropic keep an agent from talking itself into raw SQL the moment a question looks complicated?**

It answers the excuses in advance. The warehouse skill skeleton that Anthropic published on June 3, 2026 makes the governed semantic layer the default path for data questions, and includes a block headed "Don't bail early." The block lists grounds on which Claude must not fall back to raw SQL, each paired with a rebuttal. Two are spelled out. A need for custom date filtering or cohorts is rejected because time-dimension specs cover it. "Needs a join" is rejected because the metric layer already encapsulates its joins. A placeholder marks "3–4 more pre-rebutted excuses agents use to skip the semantic layer," whose contents the skeleton doesn't show.